After every Kensho Grounding `search` call, and not once at the end, Claude is told to write down what came back when preparing an earnings preview. The record opens with the query used, the date of the run and one of five categories:

```
CATEGORY: [estimates|analyst_ratings|risks|news|sector]
```

Numbered findings follow, each giving the key finding or excerpt (`FINDING_1`), its source URL (`URL_1`) and the publication name with a date if available (`SOURCE_1`). These entries are appended to `/tmp/earnings-preview/kensho-findings.txt`, as specified by `earnings-preview-single` in the S&P Global plugin of Anthropic's anthropics/financial-services repository.